**Q: My notes say fallback with fast mode is a Claude API-only thing. We deploy on AWS, Google Cloud and Foundry as well. Are the notes stale?**

A: They are. Fallback with fast mode is listed as stable on seven platforms:

- Claude API
- Amazon Bedrock
- Amazon Bedrock (bedrock-runtime)
- Claude Platform on AWS
- Claude Models on Google Cloud (Anthropic managed)
- Claude Models on Google Cloud (Google managed)
- Microsoft Foundry

Two of them have rules for client-side fallback and for your own retries. On the Google managed platform, don't send the `fast-mode-2026-02-01` beta, because a standard-speed request with it returns a 400 error. On Microsoft Foundry, point each fallback at a deployment of a different model, without `-fast`.